**Q: I learn best by copying working stuff. I heard the plugin-dev command-development skill has a file of ten ready-made slash command examples. True?**

True. The file is simple-commands.md, and it holds 10 complete command examples for Claude Code. They cover code review commands, testing commands, deployment commands, documentation generators, Git integration commands, and analysis and research commands. It is one of two example files in the command-development skill, which belongs to the plugin-dev toolkit in the anthropics/claude-plugins-official repository. The other, plugin-commands.md, has 10 plugin-specific examples, and the two files total ~6,000 words.